Six tools in the Claude for M365 add-in begin running without first being held for the user's approval. Four belong to Outlook: `update_writing_style`, `set_appointment_recurrence`, `present_draft_event` and `present_draft_email`. The other two are `store_blob` and `execute_office_js`, the tool that runs scripts written by Claude. In telemetry routed to a custom OpenTelemetry collector (Claude Enterprise or direct-provider deployments), their `agent.tool_execution` spans usually show `tool.accept_decision` as `deferred` under "Ask before edits" and "Accept all edits", even for a script that only reads. Under "Skip all permissions" the usual value changes to `auto_accept`.